**No hot reload for wrapped MCP tools?**

*My worker keeps its MCP connection open the whole time. Shouldn't that live connection mean it notices when the server registers another tool?*

The open session carries tool calls, but it doesn't refresh the tool list. In a Claude Managed Agents (beta) self-hosted sandbox, wrapped MCP tools are declared rather than discovered at runtime. The worker lists the server's tools a single time, at startup, and it cannot add tools to a running session. In a Python worker, the listing happens before `EnvironmentWorker` runs:

```python
await mcp_session.initialize()
listed = await mcp_session.list_tools()
mcp_tools = [async_mcp_tool(tool, mcp_session) for tool in listed.tools]
```

A tool that the server gains later is absent from `mcp_tools`. To make it available, declare the tools again, on the agent or on an idle session, and then restart the worker.